**`IZoomVideoSDKRawDataPipe`**

`IZoomVideoSDKRawDataPipe` is the object behind the Zoom Video SDK's Raw Data Pipe on Windows, the path where your code receives video frames. `user->GetVideoPipe()` returns it. Calling `subscribe(resolution, delegate)` with your own `IZoomVideoSDKRawDataPipeDelegate` starts delivery, and `unSubscribe(delegate)` stops it. In this example from the partner-built Zoom plugin in Anthropic's knowledge-work-plugins repository, `VideoRenderer` is a class derived from `IZoomVideoSDKRawDataPipeDelegate`:

```cpp
IZoomVideoSDKRawDataPipe* pipe = user->GetVideoPipe();
VideoRenderer* renderer = new VideoRenderer();
pipe->subscribe(ZoomVideoSDKResolution_720P, renderer);

// To stop
pipe->unSubscribe(renderer);
```